Non-blocking polling that ends on an empty queue is the behavior a self-hosted Claude Managed Agents worker wants after a webhook wakes it. A null block time keeps the poller from waiting, and the drain flag stops it once nothing is left to claim. The reclaim option picks up items leased to a dead worker, and auto-stop is disabled because `handle_item` issues the stop. Python passes `block_ms=None, reclaim_older_than_ms=2000, drain=True, auto_stop=False` to `client.beta.environments.work.poller`. The TypeScript equivalent is `blockMs: null, reclaimOlderThanMs: 2000, drain: true, autoStop: false`.